Claude Sonnet 5.5 at `xhigh` and `max` effort can begin rounds of review on its own initiative once it has finished a task. Those rounds take more time and more tokens. To keep that work on the task, add a prompt to your system prompt: the one under the heading "Thoroughness at `xhigh` and `max` effort" in Anthropic's Prompting Claude Sonnet 5.5 guide.